A data analyst at a bike-share operator is designing a table that stores a nightly snapshot of each AI agent the company runs. She needs to know which columns to create and which must tolerate empty values.

Her snapshots come from Get Agent (`GET /v1/agents/{agent_id}`), the Claude API's beta Managed Agents endpoint. Its example 200 response has sixteen top-level fields: `id`, `archived_at`, `created_at`, `description`, `execution_identity`, `mcp_servers`, `metadata`, `model`, `multiagent`, `name`, `skills`, `system`, `tools`, `type`, `updated_at` and `version`. Three of them appear in that example like this:

```json
{
  "archived_at": null,
  "execution_identity": {"type": "service_account"},
  "multiagent": null
}
```

She makes `archived_at` and `multiagent` nullable, since both are `null` there, and stores `execution_identity` as JSON because it is an object, not plain text.